`bleu_eval.py` is one of three custom evaluation scripts in the Promptfoo suite of the claude-cookbooks summarization guide from Anthropic. It implements the BLEU score, whose name stands for Bilingual Evaluation Understudy. BLEU measures the similarity between machine-generated text and reference texts. The suite's other two custom scripts are `rouge_eval.py` and `llm_eval.py`.